**I'm new to all this. If we host for Claude Corps Cohort 2, do we get to meet the fellows, and where can I learn how the pairing gets decided?**

Host organizations in Claude Corps Cohort 2 go through a selection and matching process, and in that process they meet fellows and are matched with them. The place to learn the details is the webinar "Claude Corps Cohort 2: How to Become a Host Organization", which is available on demand. In it, Anthropic, CodePath and Social Finance explain how and when decisions are made, as well as how an organization will meet and be matched with fellows.